Rosa manages the office at a twelve-person architecture studio. The studio keeps its staff records and payroll in Justworks, and Rosa already does much of her daily work in Claude. She wonders whether she can reach those records without leaving the conversation she has open.

The Claude marketplace has a listing for this purpose: the Justworks Official MCP Server. It connects a Justworks account to Claude and gives access to company, employee, payroll and time data from within Claude. The listing's own tagline is "Access your company, employee, payroll, and time data". To set it up, Rosa uses the "Add to Claude" link on the listing, which opens in a new tab, and connects her Justworks account. Her company's HR data is then accessible within Claude.